Get Tunnel Certificate is an endpoint of the Tunnels API, a research-preview part of the Claude API. It fetches a single tunnel certificate by its ID, using this method and path:

```
GET /v1/tunnels/{tunnel_id}/certificates/{certificate_id}
```

A tunnel certificate is a CA certificate attached to a tunnel, so the path names the tunnel first and the certificate second. Requests need the `anthropic-beta: mcp-tunnels-2026-06-22` header, and the endpoint may change without a deprecation period while the Tunnels API is in research preview.